A Bundle in Claude Tag is a named set of access. When turning Claude on in an approved Slack channel with the Claude Tag API, which is in beta for Claude Enterprise organizations only, attach each Bundle that the channel needs right after setting up the channel with `enabled` set to `true`. That timing gives the channel's first session its tools.